**"Strict" mode and the schema you provide**

"Strict" mode is supported by tool use, the Claude API feature in which developers define tools with JSON schemas and responses can contain instructions for calling them. Its effect is on the JSON that the model outputs: that JSON is made to follow the JSON schema supplied in the input parameters. Developers working with tools in the Anthropic Java SDK turn to this mode when conformance to their schema is the requirement.